Yuki, new to a team that runs a GitHub MCP server, sees the word "webhook" in two places and assumes that one set of settings covers both. She tries to find the repository's callback configuration in the MCP client and gets nowhere. The GitHub example in SEP-3415, the MCP Events extension (created 2026-10-05), has two webhook hops, and they are unrelated.

The first hop runs from GitHub to the MCP server. It uses GitHub's native repository webhooks, is configured on the server side, and lies outside the Events extension. The second hop runs from the MCP server to the forward proxy that buffers events for the client. That one is the MCP webhook, which the client creates by calling `events/subscribe`. Yuki should look on the server side for the repository webhook, and at the `events/subscribe` call for the proxy's URL and secret.